**Q: After reserving for the final re-run, we can't afford our whole latency search on a Claude API workload. What gets the money first?**

Spend down this list and stop where the budget ends. A configuration here is one combination of Claude model, effort and thinking, and a pass runs a set of them over the same tasks alongside the baseline, your current setup.

1. Measurements that need only a single request, logs or counts, with caching first.
2. The quick first pass over the model configurations.
3. The first full pass over the eval for configurations still in.
4. Later passes of those configurations.
5. Changes measured alone on the eval, ordered by expected saving.
6. Combinations, meaning sets of changes switched on together.

Combinations come last, so they are the first stage lost when funds run short.